Before retiring an old Admin API key (`sk-ant-admin01-...`), the sysadmin of a language-school network wants to know which jobs still use it. He searches the Compliance API Activity Feed for `admin_api_key_actor` entries, finds none recently, and forgets about an hourly job that reads the feed with that key.

One Admin API key can be recorded under two actor types, depending on what it was used for. Managing users, invites, workspaces or API keys produces `admin_api_key_actor`, identified by `admin_api_key_id`. Calling the Compliance API produces `api_actor`, identified by `api_key_id`. His search has to cover both values of `actor.type`.

The `api_actor` results will include more than Admin API keys. Compliance API calls made with a Compliance Access Key get that type too, as do Claude API requests made with a customer-issued API key.